**Letting the pipeline handle judgment work**

A broken build, a flaky test, or an unwritten changelog usually stalls until a person has time to look, because scripts cannot make those calls. Running Claude Code non-interactively in the pipeline lets the agent take on that work instead. Teams should not start here, though: automation speeds up whatever flows through the pipeline, so the checkpoints have to be in place beforehand, namely AI review in the PR loop and hooks that act as approval gates. The AI-native SDLC playbook calls this its CI/CD integration and deployment play.